**The framework behind the Train the Trainer kit**

Claude Academy's AI Fluency for pK-12 Train the Trainer kit is based on the AI Fluency Framework. Two professors developed that framework: Prof. Rick Dakan of Ringling College of Art and Design and Prof. Joseph Feller of University College Cork. The kit itself equips a facilitator to run an AI Fluency session for pK-12 educators.